The first dry run of a new provisioning repository at a ferry-ticket booking service proposes creating everything: a trusted identity provider, two machine identities and their access rules. All of them already exist, because a developer set them up by clicking through the Claude Console.

Resources made with the Console's **Connect workload** wizard are ordinary Workload Identity Federation (WIF) issuers, service accounts and rules, and Claude Platform's Admin API can list them. The right move is to list them and import them into the infrastructure-as-code state instead of recreating them. With an `org:admin` OAuth token, the Python SDK prints the IDs to import:

```python
client = anthropic.Anthropic()

for account in client.organization.service_accounts.list(limit=20):
    print(f"{account.id}: {account.name}")

for issuer in client.organization.federation.issuers.list(limit=20):
    print(f"{issuer.id}: {issuer.name}")
    for rule in client.organization.federation.rules.list(issuer_id=issuer.id):
        print(f"  {rule.id}: {rule.name}")
```